Before reporting a Claude user to Anthropic for copyright infringement, a claimant needs to prepare two descriptions, two statements, a signature and contact details. The descriptions cover the copyrighted work and the location of the disputed material on the platform. One statement expresses a good-faith belief that the use is unauthorized; the other, made under penalty of perjury, confirms accuracy and the claimant's ownership or authority. The signature belongs to the person authorized to act for the owner. Together these six elements are the required contents of a written copyright infringement claim.